An engineer comparing Fable versions on Amazon Bedrock can't run all of them through a single `bedrock-mantle` client. Two versions are reachable there with open access: `anthropic.claude-fable-5` selects Claude Fable 5, and `anthropic.claude-fable-5-1` selects Claude Fable 5.1. The third version in the comparison needs a different route, because Claude Fable 5.2 is offered on the `bedrock-runtime` endpoint alone. That endpoint is where the `InvokeModel` and `Converse` APIs live.